A technical recruiter named Tomás received an odd request from a hiring manager. The company wanted someone who could plan like a product manager, build like an engineer, and spend the week looking after everything around Claude Code. Tomás had no job title to put on the posting.

Anthropic has a name for the position. Its May 14, 2026 article on Claude Code in large codebases describes the "agent manager" as an emerging role in several organizations. An agent manager is a hybrid PM/engineer function dedicated to managing the Claude Code ecosystem.

For the posting, Tomás can list both halves of the hybrid, product management and engineering, and state that the job is dedicated to Claude Code. He should expect the title to be new to candidates, since Anthropic calls the role emerging and reports it in several organizations rather than across the industry.